Tomás runs a support team, and his Claude Code plugin drafts replies to customer tickets. A good draft names the problem and offers a next step, but the wording differs every time, so keyword lists keep misjudging it.

The `llm` grader in Claude Code plugin evals (`claude plugin eval`) suits qualities like these. It takes `criteria`, the rubric, and `focus`, which selects what the judge sees and defaults to Claude's final response. A judge model votes on the rubric three times, and the grader passes when at least two of the three votes are PASS.

In the `.md` grader layout under `graders/`, the file body is the criteria:

```markdown
---
type: llm
focus: last_message
---
The reply restates the customer's problem and offers one concrete next step.
```

Judge graders are real model calls on his account, so they count against his plan's usage or API bill.